**I raised a workspace limit but nothing changed**

*My update through the Claude Admin API succeeded a few minutes ago. The workspace still seems held to the old limit, and a list call right after the update showed the old number. Did it really save?*

Both observations fit normal behavior. Workspace limit changes made with the Rate Limits API take effect within about an hour, and until yours does, the workspace's requests remain limited by the previous values.

The list endpoint can lag as well: a list request made immediately afterward might not show the change yet. The response to the update itself does include your request's changes, so check that one to confirm what you set. If you need a higher limit for a scheduled job, make the change about an hour or more ahead.